The follow-up request after a mixed Claude API response, meaning one with a client `tool_use` block plus a `server_tool_use` block that has no result yet, must meet two conditions. Its `user` message contains only the `tool_result` blocks for the client tools, and its `tools` array is the same as before. Text after the results ends the turn early; for a server tool Claude called directly, the request then fails with a 400 error naming the unresolved server tool.

```json
{
  "role": "user",
  "content": [
    {
      "type": "tool_result",
      "tool_use_id": "toolu_01A09q90qw90lq917835lq9",
      "content": "15 degrees"
    }
  ]
}
```